A machine learning engineer has run the support-desk example of Anthropic's single agent loop kit against a real model, and several results look poor. He also made a second change that he tested only offline. He asks how to write both up.

The kit's CLAUDE.md requires saying what was actually run, in three places:

- A new live run goes in `examples/support-desk/example-run/`, with its results as they came out, bad ones included.
- The part of `README.md` titled "What has run on a real model" must be kept true.
- The pull request says when a change was only checked offline.

He therefore stores the disappointing numbers unedited alongside the good ones, updates the README where the new run affects it, and states in the pull request that his second change never ran on a real model.